**The `coordinator` multiagent type on Amazon Bedrock**

`coordinator` is the only multiagent type available in Claude Managed Agents on Amazon Bedrock (beta). A coordinator agent lists other agents, which run as subagents in its sessions. Two other multiagent orchestration options, the `multiagent_20261001` type and advisors, are not available on Amazon Bedrock, so an agent definition that relies on either of them doesn't transfer from the Claude API as written.